An IT director at a mid-sized company has been asked whether to give a new AI assistant to everyone at once or try it on a few people first. The roofing manufacturer TAMKO Building Products chose a small trial first, according to its customer story with Anthropic. Late in the year before the interview, TAMKO gave Claude to a test group of ten people. Within weeks those ten had moved nearly all of their daily work to it, and CEO David Humphreys said that was why TAMKO rolled Claude out company-wide in January. From that January to the time of the story, active Claude users at TAMKO grew from 26 to 503, which is more than half the company.